**Worked example: from a new dream to a session that uses its memory**

A team's coding agent on Claude Managed Agents has collected duplicate and stale notes in its memory store. The team runs a dream, an asynchronous job that reads the store plus past session transcripts and writes a reorganized store. The feature is in research preview on the Claude API, and the Python SDK sets its `dreaming-2026-04-21` beta header.

```python
import time

dream = client.beta.dreams.create(
    inputs=[
        {"type": "memory_store", "memory_store_id": store_id},
        {"type": "sessions", "session_ids": [session_a, session_b]},
    ],
    model="claude-opus-5-6",
)

while dream.status in ("pending", "running"):
    time.sleep(10)
    dream = client.beta.dreams.retrieve(dream.id)
    print(f"status={dream.status} input_tokens={dream.usage.input_tokens}")
```

The loop checks every 10 seconds and prints the input tokens used so far. Expect a wait of minutes to a few hours, depending on how many transcripts were supplied.

Leaving the loop does not prove success, so the team checks `status`. On `failed`, they read `error.type`. A `timeout` means that the pipeline used up its runtime budget, `memory_store_org_limit_exceeded` means that the organization hit its memory-store cap during provisioning of working storage, and `internal_error` marks an unclassified failure. Other types are possible.

This run ends as `completed`, so the output is fully populated. It is a normal memory store in the workspace, and the team reviews it in the Claude Console (the Memory Stores API works too). Satisfied, they pick its ID out of `outputs` and attach it:

```python
output_store_id = next(
    output.memory_store_id for output in dream.outputs if output.type == "memory_store"
)

session = client.beta.sessions.create(
    agent=agent_id,
    environment_id=environment_id,
    resources=[
        {"type": "memory_store", "memory_store_id": output_store_id},
    ],
)
```

Here the new store replaces the old one, but attaching both is allowed. Had the review gone badly, the team could have deleted or archived the output.